To read who a member-owned Plugin is shared with, a Claude Enterprise organization needs a key with one of three scopes. With an Admin API key, `read:plugins` works and so does `read:org_audit`. With a Compliance Access Key, the scope is `read:compliance_org_data`, which is not accepted unless the Compliance API is enabled at the time. These are the accepted credentials for the List Plugin Shares endpoint of the Plugins API, `GET /v1/organizations/plugins/{plugin_id}/shares`, in the Claude API.